Turning Claude's batch content moderation reply into usable Python data takes two steps. The batch prompt, which contains several user messages, asks for a JSON object, and that JSON arrives as text within the content blocks of the `client.messages.create` result, called `response` below. The code first selects the earliest block of type `"text"`, then parses that block's string:

```python
text_block = next(block for block in response.content if block.type == "text")
assessment = json.loads(text_block.text)
```

Selection is done with `next`, and parsing is done with `json.loads`.